A new contributor has to fix a bug in how a ticket gets passed to a friend and cannot tell which server file to open. In the entertainment example of the anthropics/commerce-agents repository, the example's own routes are split between two files. `api/main.py` holds the routes for holds, the waitlist, the wallet, transfers and demo returns, so the transfer bug starts there. That file is also where notices from the ticketing engine reach the agent, delivered as app events. `api/merchant.py` covers the seller's side: it serves the upcoming shows on the overview and the `/pacing` read. Had the ticket been about a show missing from the portal's overview, or about the pacing read, `api/merchant.py` would be the file to check.